**Q: `/skills` in Claude Code is the complete list of skills, right? I ask because `/context` shows a few skills that `/skills` doesn't, and I assume that's a bug.**

A: It isn't a bug, and `/skills` isn't the complete list. The two commands cover different sets. `/skills` lists the available skills from project, user and plugin sources, and it leaves out bundled skills. The skills section of the `/context` output does include bundled skills, which explains why you can see extra entries there.

Use `/skills` when you want detail on skills from your project, user or plugin sources. Use `/context`, which shows everything occupying the current session's context window, when you want to see bundled skills as well.